Aisha, a security analyst at a media company, is filling in a checklist that pairs each way data could leave a developer's laptop with the log entry that records it. One row stays blank however long she searches the event names. That row is Remote Control in Claude Code. It is a path that can carry session content off a machine, and it has no dedicated OpenTelemetry event, unlike hooks, which have `hook_execution_start`, or plugins, which have `plugin_loaded`.

Remote Control does have a managed control. Administrators restrict it with the managed settings key `disableRemoteControl`. Aisha's checklist should therefore list `disableRemoteControl` in the control column and "no dedicated event" in the event column.